**Fields of `text_editor_20250124` and `text_editor_20250429`**

The `text_editor_20250124` and `text_editor_20250429` text editor tool definitions in the Claude API's beta Messages API require `type` and `name`. Both accept five optional fields: `allowed_callers`, `cache_control`, `defer_loading` (a boolean), `input_examples` (an array of maps) and `strict` (a boolean). The example adds the two booleans to a `text_editor_20250124` definition.

```json
{
  "type": "text_editor_20250124",
  "name": "str_replace_editor",
  "defer_loading": false,
  "strict": true
}
```